**A colleague says Claude Opus 5.5 always rejects edited history, but I recall it going through. Is there an experiment that settles it?**

You could both be right. On Claude Opus 5.5, a request that fails the prefix check, the test that `system`, `tools`, and earlier messages are unchanged since a thinking block was produced, can get either a 400 error or no error. Claude Fable 5.1, Claude Sonnet 5.5, and Claude Haiku 5.5 behave the same way. A two-step test on the Claude API shows which case a request gets:

1. Take a conversation containing a thinking block from Claude Opus 5.5, and change or add `system`.
2. Send it to Claude Opus 5.5 with the `thinking-binding-controls-2026-08-01` beta header, leaving `prefix_mismatch_behavior` unset.

The outcome describes that single request only, so it won't settle how later ones behave.